The timing of progress updates in a stream includes a normal pause. On the Claude Messages API, these short notes between tool calls become visible with `thinking.display` set to `"updates"` and the `thinking-display-updates-2026-08-18` beta. When an app streams such a response from Claude Opus 5.6 or another supported model, several seconds can pass before an update arrives. That wait is expected behavior, so a status line may hold its earlier text for that long.